`chat_channel:read` is a Zoom classic OAuth scope whose description is "View current user's team chat channels". The scope reference in the Zoom plugin of Anthropic's knowledge-work-plugins repository ties seven APIs to it: Get a channel, List channel members, List channel administrators, List the members of a mention group, List channel mention groups, List user's channels, and Search user's or account's channels.